At an energy consultancy, a script asks Claude for a long analysis of electricity usage, saves the token when the answer pauses, and continues later. The developer notices that one response also returned a `container`, which the script throws away.

That value has to be kept. With Resumable Messages, the Claude API beta (header `resumption-2026-10-08`) that lets one assistant turn span several requests, a resuming request sets `resumption.token` to the resumption token of the paused response. If a response in the turn returned a `container`, the resuming request sends the container ID too. The consultancy's script should therefore store four things between calls: the request, the complete blocks from `content`, the latest `container` ID if there is one, and the last token, which expires after 24 hours. When no response returned a `container`, there is no ID to send.